An IT administrator at a company's legal department is taking inventory of what a patent litigation research add-on brings to Claude. She has recorded the lookup and list tools and wants the names of those left over, the ones named for downloading, reading and bookmarks.

In the Ex Parte connector for Claude, five tools fall outside the `find`, `get_` and `list_` names:

```
download_document
load_context
read_context
read_context_file_page
bookmark_status
```

They sit beside the connector's described abilities to get source documents, read passages with page references, continue longer source text in sections, and save useful items under an optional bookmark permission. For her inventory she also notes the conditions of use. The connector works with an Ex Parte Enterprise account, MCP must be enabled for that account, and record permissions and document availability apply.